**Telling whether a terminal session is reachable remotely**

To confirm that an interactive Claude Code terminal session is connected to claude.ai through Remote Control, look at the footer for a small link to the session on claude.ai. With fullscreen rendering, the link is at the top of the conversation instead, so scroll up. A terminal without enough width for the link doesn't show it at all. This link is the `/rc` indicator, and Claude Code displays it while Remote Control, which lets a phone, tablet or browser continue a local session, is connected.